For a home-lab troubleshooting bot, a hobbyist developer wants three abilities in one Python request: look up error messages online, run shell commands, and get direction from a stronger model.

The third ability is the advisor tool, a beta feature of the Claude Messages API (header `advisor-tool-2026-03-01`). The executor, meaning the faster model handling the task, consults an advisor model that reads the conversation and returns a plan. All three definitions share one list:

```python
tools = [
    {"type": "web_search_20250305", "name": "web_search", "max_uses": 5},
    {"type": "advisor_20260301", "name": "advisor", "model": "claude-opus-5-6"},
    {
        "name": "run_bash",
        "description": "Run a bash command",
        "input_schema": {
            "type": "object",
            "properties": {"command": {"type": "string"}},
        },
    },
]
```

The first entry is web search with `max_uses` set to 5. The second names `claude-opus-5-6` as the advisor, which Anthropic runs server-side. The last is a custom client tool whose `input_schema` takes a `command` string. The executor may use all three within a single turn.